**As an admin, can I limit which hosts and folders people browse saved sessions from when they use `/resume` over SSH in Claude Desktop on Amazon Bedrock?**

Two keys control this. Users can't list or select saved Claude Code sessions on a host that `sshHostAllowlist` doesn't allow.

If you set `allowedWorkspaceFolders`, users also can't list or select sessions for a folder outside that list. What matters is the folder's real location on the host. An empty list blocks listing and selecting for every folder.

The list applies to the folder that the user picks. A terminal session isn't bound by it, so file contents from elsewhere on the host can still be in a conversation that reaches the device.